Guided setup of a new Claude for Government organization begins with an introduction (**Welcome**), then lists the available tiers (**Seat tiers**) and shows the status of seats and credits (**Seats & credits**). Next come switches for the Claude products members sign in to (**Products**, the step marked **Optional**), and last is the full readiness checklist (**Finish**). Together these five steps make up the organization setup wizard that organization owners use.